**`claude --settings` with a `model` key**

`claude --settings` followed by inline JSON starts Claude Code with the given keys applied to that session and not saved. This command sets the `model` key to `claude-opus-5-5`:

```bash
claude --settings '{"model": "claude-opus-5-5"}'
```

The session it opens runs on Opus, and your default model stays as it was. Values passed this way rank above user, project and local settings files but below an organization's managed settings.